Some repeated spawn requests in a Claude Code self-hosted environment (public beta for Team and Enterprise plans) are not caused by a failing `spawn-runner` hook. Anthropic can abandon an earlier request, or abandon starting the session on its runner, and try again. A lone instance needs no follow-up, while a recurring pattern on a single session or on many should go to your Anthropic account team. With Claude Code v2.1.318 or later on the orchestrator, the hook recognizes this case by a `CLAUDE_RUNNER_SPAWN_REASON` of `server_retry`.